A university lab builds literature-review agents and wants warnings sent by email. The campus mail relay listens on 2525, and the sample configuration that the developer copied mentions no port at all.

The sample works without one because self-hosted Claude Managed Agents has a default. The setting `mail.port` (environment variable `CMA_MAIL__PORT`) is the SMTP server's port, and it is `587` when left unset. A relay on 587 needs nothing extra. For the campus relay, the developer adds the value to the settings file, which is where it belongs on Docker Compose and Kubernetes:

```yaml
mail:
  host: smtp.example.com
  port: 2525
  from: cma-server@example.com
  recipients:
    - alerts@example.com
```

The port stays out of `mail.host`. Whichever port is chosen, the agent server must reach the relay directly, and the relay must offer STARTTLS with a trusted certificate. Port `465` is not an option, because it prevents startup.